**`CLAUDE_CODE_MAX_WEB_SEARCHES_PER_SESSION` and `CLAUDE_CODE_MAX_SUBAGENTS_PER_SESSION`**

`CLAUDE_CODE_MAX_WEB_SEARCHES_PER_SESSION` tunes the session-wide limit on WebSearch tool calls that Claude Code 2.1.212 added to stop runaway search loops; the default is 200. `CLAUDE_CODE_MAX_SUBAGENTS_PER_SESSION` overrides the per-session cap on subagent spawns from the same release. That cap also defaults to 200 and exists to stop runaway delegation loops. Running `/clear` resets the subagent budget.